**Q: Why is diagnostics handled differently from returns and account in the single-agent-loop-kit support-desk example? I expected everything small to just get folded in.**

The difference is how much it reads. In the example in anthropics/single-agent-loop-kit, the `diagnostics` subagent downloads a 900-line device log, about 50 KB, on every call. The synthetic traces show about 30,000 input tokens per call, against 1,000 to 3,000 for the other subagents, and nothing else needs the log afterwards.

The answer key therefore gives it the verdict `as-tool`, meaning the subagent is called as a tool. The job fits one bounded call: a serial number goes in, and a fault and a fix come out. By contrast, `returns` and `account` are both marked `fold`.